The status report from the integration-management skill in Anthropic's claude-for-legal corporate-legal plugin opens with a work-product header followed by a privilege warning. The warning says the report is derived from the purchase agreement, diligence findings and post-closing integration records, then continues: "It inherits their privilege and confidentiality status — distribution beyond the privilege circle can waive privilege. Confirm the recipient list before sending." Both elements appear above the integration status title and executive summary.